**Q: My Claude Code `/model` list has become very long. Is there a way to filter it instead of scrolling?**

Yes, if the list is long enough. Claude Code 2.1.334, released December 1, 2026, added a search box to the `/model` picker that appears when the list holds more than 25 models. The search matches both model names and model IDs, so you can look a model up by either one. Once the search box is showing, press ↓ to get to the `s` key and the number keys. A list of 25 models or fewer doesn't meet the condition for the box. If yours is longer and you still see nothing, check your installed version:

```
claude --version
```